"Platform-specific issues" is a short entry in the Flutter troubleshooting guide of the Zoom plugin for Claude. For apps using the Zoom Video SDK, it gives two steps. The developer should confirm that the iOS/Android native setup and package versions match, and should rebuild clean whenever the plugin or native versions change.